One successful tool call shows how Claude handled one situation. To confirm that Claude uses developer-defined tools correctly more broadly, a developer working with the Claude API should try a range of scenarios and inspect the results. With `search_database` and `send_email` both available, that could mean checking which tool Claude chooses for different requests and what inputs it supplies. This verification across varied cases is known as testing tool interactions, one of the recommended practices for effective tool use.